**Since everyone signs in as themselves, can engineering and finance get different Bedrock permissions from a single Claude Desktop on 3P configuration?**

Not from a single configuration. In-app AWS sign-in for Claude Desktop on 3P with Amazon Bedrock allows one AWS account and role per deployment. Users do authenticate individually through IAM Identity Center, but every user in a given managed configuration signs in to the same AWS account and assumes the same permission set. To give the two groups different Amazon Bedrock permissions, deploy distinct configuration profiles with different `inferenceBedrockSsoRoleName` values: one profile for engineering and another for finance.